The `env` and `azure` values of `inference.credentials.supplier` each bring one more required setting on a self-hosted Claude Managed Agents server with `inference.provider: gateway`. For `env`, `inference.credentials.env.var` holds the name of the environment variable that contains the model gateway key, not the key itself. For `azure`, `inference.credentials.azure.scope` holds the scope that the server requests tokens for: the application ID URI or application ID of the gateway's app registration, followed by `/.default`.

```yaml
inference:
  credentials:
    supplier: azure
    azure:
      scope: "<application-id>/.default"
```